A controller at a crypto treasury opens the month-end ledger and finds thousands of near-identical small entries headed for the ERP. She wants them collapsed, and she wants to know how the groupings will be chosen. The `tres-rollup-rules` skill in the TRES Finance plugin for Claude Code proposes rollup rules, each of which consolidates repetitive sub-transactions into one entry per day or month. It tells Claude to weigh five criteria when picking candidates: coverage, meaning each rule should claim a meaningful share of its group; an optional discriminating filter; the interval; the rules that already exist; and overlap between rules. For every candidate, the skill also has Claude note why that combination was chosen, so the controller has a stated reason behind each proposed grouping.